A shrinking consultancy is moving its Claude subscription from Enterprise to Team. Its administrator, Olu, currently gives analysts and engineers different Claude Code policies and wonders what survives the move.

Separate policies per group depend on group configurations, which require an Enterprise plan. On a Team plan, Claude Code server-managed settings apply uniformly to all users in the organization, so analysts and engineers will share one policy.

Olu should prepare before the plan changes. First, he copies the settings that members need into the organization-wide configuration at `https://claude.ai/admin-settings/claude-code/managed-settings/org-wide`. Then he switches to organization-wide mode, using the banner at the top of the **Organization settings > Claude Code > Managed settings** page, which applies that configuration to everyone. The order matters: the needed settings go into the organization-wide configuration before he makes the switch.